# Decision Guide: Which MCP Group Should Hear Your Idea?

Before writing a Specification Enhancement Proposal (SEP) for the Model Context Protocol (MCP), identify the roadmap priority area it belongs to, raise it with the relevant Working Group, and bring that group's support with the proposal. The cases below match common ideas to planned deliverables in the roadmap updated on 2026-11-16.

**Your clients poll constantly to learn whether a job finished.**
Go to the Tasks & Events Working Group. It owns server-initiated events: channels and subscriptions for push delivery, including webhooks, so that servers can announce completed asynchronous work.

**You find that Tasks, `subscriptions/listen` and progress notifications don't line up.**
The roadmap names this risk, that these concepts share no lifecycle, cancellation model or error surface. A composition review is planned by the Tasks & Events and Transports Working Groups with the Agents Interest Group, covering in-progress primitives such as Tasks and Triggers.

**You want local servers to use the same transport as remote ones.**
The Transports Working Group owns HTTP over stdio, which would make Streamable HTTP the only binding and carry it over stdin/stdout. HTTP/2 is the approach the maintainers believe can add multiplexing while keeping subprocess security and lifecycle guarantees.

**You want to version tool call results.**
This also belongs to the Transports Working Group, which plans ETag support. It extends SEP-2549, which added `ttlMs` and `cacheScope` to list results and resource reads.

**Your idea fits an area but matches no listed item.**
Listed items are only the deliverables prioritized for this period. The remainder is open scope that Working Groups are expected to fill, and the Core Maintainers named for each area can be reached on Discord.